**Requests are hitting my Inference hooks server with no `webhook-*` headers at all. I thought every call was signed?**

Those signature headers appear only once your organization has a signing secret. Until then, Anthropic doesn't include them.

What every Inference hooks request does carry (the feature is for Claude Enterprise organizations only) is three fixed headers:

| Header | Value |
| --- | --- |
| `Content-Type` | `application/json` |
| `User-Agent` | `anthropic-dlp/1` |
| `Accept-Encoding` | `identity` |

Any custom request headers your administrator configured are sent alongside them. If your AI security server sees the fixed three but no `webhook-*` headers, check with your administrator whether a signing secret exists yet, and add signature verification before you enforce verdicts.